**Q: What object type comes back when I retrieve a Claude Tag Slack channel? I'm naming things in my wrapper and want to match the API.**

The return type is `BetaClaudeTagSlackChannel`. That is what the Claude API's beta Get Slack Channel endpoint, `GET /v1/organizations/claude_tag/slack_channels/{id}`, gives you. The object represents a Slack channel set up for Claude Tag, along with its settings.

One type covers both ways of calling the endpoint. Without `include_inherited`, the object carries the settings that the channel stores. With `include_inherited=true`, it carries the settings that apply in the channel. If your wrapper passes these objects around, it helps to keep track of which mode produced each one, because `settings` means something different in each.